**Expiry of a private suggestion**

A private suggestion in Claude Tag is a card in a Slack thread that only one person can see, offering work Claude could do for them. It expires after a day. Once that day has passed, the way to have Claude do the offered work is to @-mention Claude in the same thread.